**Authenticating to the MCP Registry with GitHub**

GitHub is one of several authentication methods that the MCP Registry (currently in preview) supports for publishing a Model Context Protocol (MCP) server. In this flow you visit `https://github.com/login/device`, type the code printed in your terminal, such as `ABCD-1234`, and authorize the application. Success looks like this back in the terminal:

```text
Successfully authenticated!
✓ Successfully logged in
```

The flow begins with a command from the Registry's official CLI:

```bash
mcp-publisher login github
```